**Why does my Claude Desktop SSH session show an "overridden" warning but keep going? I thought refuse would stop it.**

One cause is Claude Code's `sandbox.excludedCommands` setting on the host. The sandbox in a Claude Desktop SSH remote session doesn't cover any command listed there. When `sshHostSandboxUnavailable` is `refuse` (the value that stops SSH Code sessions on hosts where your policy's sandbox can't start) and Claude Code reports such excluded commands, Claude Desktop displays the `overridden` warning rather than refusing the session. The session carries on, and the excluded commands stay outside the sandbox. Excluded commands are one of the gaps that `refuse` leaves open.